**Q: Claude Haiku 5.5 returned a `thinking` block and then nothing. No error, no answer text. Where do I look first?**

Check `max_tokens`. On Claude Haiku 5.5, thinking tokens count toward that limit, and adaptive thinking, where the model determines when and how much to think, is on by default. With a small limit, the response can stop after a `thinking` block and before any text is produced. It's easy to miss during a migration because `max_tokens` values carried over from Claude Haiku 4.5 stay valid, so the request is accepted as before. A low limit is one possible cause, and you can test it by raising the value so that there is room for both thinking and the answer. Claude Haiku 5.5 returns up to 128k output tokens.